**Support ticket: thinking on Claude 4-series models across several clouds**

**Customer:** We run older Claude models in a few places, including Amazon Bedrock and Microsoft Foundry. Is thinking something we can rely on there, or is it only for the newest models?

**Support:** Thinking, the feature that lets Claude reason through a problem before it answers, is stable on both of those platforms. It has the same status on the Claude API, Amazon Bedrock (bedrock-runtime), Claude Platform on AWS, and Claude Models on Google Cloud, whether Anthropic managed or Google managed.

**Customer:** Which 4-series model IDs qualify?

**Support:** Six of them do. Four are Opus models: `claude-opus-4-8`, `claude-opus-4-7`, `claude-opus-4-6` and `claude-opus-4-5-20251101`. The other two are `claude-sonnet-4-6` and `claude-haiku-4-5-20251001`. The Opus 4.5 and Haiku 4.5 IDs carry a date suffix, so copy them exactly.

**Customer:** Our wrapper sends one set of parameters to every model. Can it assume that thinking can always be switched off?

**Support:** No. In the Messages API, thinking is on by default, and this setting turns it off only on models that accept the value:

```text
thinking: {"type": "disabled"}
```

The reverse case also exists. Where thinking is off by default, you have to set `thinking` to turn it on. Make the setting a per-model choice in your wrapper.

**Customer:** The feature listing has a "ZDR" entry. What does it say for thinking?

**Support:** ZDR stands for zero data retention. Thinking is eligible for it, with one qualification: restrictions apply to Covered Models.